**My Claude Managed Agents session paused at a $25.00 cap. I nudged the cap up by a cent and got `budget.max_list_cost must be greater than the session's consumed list cost`. Why, if the new cap is higher?**

The new cap is tested against what the session has consumed, and the old cap plays no part in the check. It may be higher or lower than the previous value, but it must be strictly greater than the consumed list cost (usage priced at public list rates); otherwise you get that 400. When a session pauses, its consumed cost usually sits a fraction past the old cap, so a tiny increase can fall short. Read the session's `usage.list_cost` and choose an amount above it, instead of adding to the old `max_list_cost`.